**Which campaign types does the "OG for Google Ads" Claude plugin cover? Just Search?**

It covers six types, and Search is one of them. The Claude marketplace listing for "OG for Google Ads: Manage, Audit & Report" shows one item under "What's included", named `google-ads` and described as "Google Ads with Opus Growth". That description names Search, Performance Max, Shopping, Demand Gen, Display and App campaigns. Beyond campaign types, `google-ads` is described as covering keywords, negatives (negative keywords), search terms, ads and extensions, bidding, audiences and conversion tracking. The description on the listing page ends with an ellipsis after "conversion tracking", so these items may not be the complete list.